A permission dialog in the main Claude Code session may name an agent as the one making the request, and Esc in that dialog denies only that one tool. This behavior dates from release 2.1.186 of June 22, 2026, which replaced auto-denial with a prompt shown to the user. The requests that started appearing this way come from background subagents.